Protecting context, working in parallel and specializing beyond what one agent can sustain are the benefits Anthropic attributes to dividing a task among several LLM instances. In that arrangement every instance has a conversation context of its own, code coordinates them, and each handles one distinct part of the job, as when an orchestrator does the planning and a subagent does the research. Anthropic calls this architecture a multi-agent system in its January 23, 2026 article for Claude Platform and Claude Code, "Building multi-agent systems: When and how to use them."